**The missing-items list in supplier-quote-request**

The missing-items list produced by the supplier-quote-request skill of Claude for Manufacturing covers what could not be located for an RFQ (request for quote) package. Each entry says what is absent, why it matters, where it should have come from, and which search failed to find it. A document search that returns nothing is reported as *not found by search*, which is not proof that the document does not exist.